A product manager at a design studio is scoping the first release of Zoom meetings in the studio's Electron desktop app. Designers would eventually like a shared drawing surface, and marketing has mentioned large broadcast events. She wonders whether all of that must be built up front, and where it would fit.

According to the Electron Meeting Embed use case in the Zoom plugin, a partner-built Claude plugin in the anthropics/knowledge-work-plugins repository, these pieces are optional. The typical flow lists raw data, webinar and whiteboard as advanced Meeting SDK modules that are enabled as needed. They come at the fourth step, after the app has joined or started the meeting and bound its controllers.

The first release can leave all three out. If the studio later wants the whiteboard or webinar module, it is enabled at that point in the flow.